A telescope observation planner lets amateur astronomers refine a night's schedule over many turns. Its session length estimate assumes that Claude's reasoning vanishes after each reply. The team is now evaluating Claude Fable 5.2 and Claude Mythos 5.2.

That assumption doesn't hold for either model. On the Claude API, thinking blocks from previous assistant turns are kept by default on Claude Fable 5.2, Claude Fable 5.1 and Claude Fable 5, and on Claude Mythos 5.2, Claude Mythos 5.1, Claude Mythos 5 and Claude Mythos Preview.

Kept blocks count toward the context window, the text the model can reference while generating a response, like any other input tokens. In later requests they are billed as input tokens. The estimate should therefore include past reasoning in each turn's input. If the team wants the blocks removed, thinking block clearing overrides the default.